# Troubleshooting: Claude Desktop on Windows ignores a new `sshTransport` value

**Symptom.** You changed `sshTransport`, the key that selects the SSH client for remote sessions, but a Windows device still connects with the old client.

**Cause 1: a central configuration replaced the registry value.** If the device receives an available bootstrap server response or configuration from the Enterprise Admin Console, that configuration overrides the registry's `sshTransport` and `sshClientPath`, even if it contains neither key. With a bootstrap server and Claude Desktop 4.29.0 or later, search `ssh.log` in the logs directory for `the device profile sets`. That text, written with the key's name, shows that the registry sets a key that the response left out. Fix this by setting the values in the server or the console.

**Cause 2: the open app hasn't applied the value yet.** Timing depends on where the value comes from:

- A registry change takes effect at the app's next configuration check.
- The value `builtin` from a bootstrap server or the console takes effect after two consecutive configuration checks return it.
- Any other value from the server or the console applies, at the latest, after the app has been reopened and has downloaded the configuration.

**Cause 3: the host is still connected.** A connected host holds on to its client until the connection drops, and that can take days.

**To apply the change now,** have the user quit Claude Desktop and reopen it. Pick the moment with care: the reopened app can fail to rejoin the session's engine, and in that case a turn that is still running on the host gets cut short.